Before matching customers against a downloaded zero data retention (ZDR) eligibility CSV from the Claude API, confirm two things: its size and its SHA-256 hash. A mismatch in either calls for fetching the entire file again. The expected values come from the request that lists versions (beta `platform-efs-attestation-2026-11-05`), where each version has an `id`, a `policy`, a `created_at` time, a `type` of `eligibility_list`, and a `file` object containing `size_bytes` and `sha256`. The Python SDK exposes them this way:

```python
import anthropic

client = anthropic.Anthropic()

page = client.beta.user_profiles.eligibility_lists.list(
    policy="efs_edc_20261119",
    limit=1,
)

for version in page.data:
    print(version.id, version.file.size_bytes, version.file.sha256)
```